# Troubleshooting MCP `prompts/get` results in a client

These entries apply to clients written for Model Context Protocol (MCP) version 2026-07-28. `prompts/get` is the method that fetches a prompt from a server.

## The call succeeded, but the result has no `messages`

A successful response, `GetPromptResultResponse`, has `jsonrpc: "2.0"`, an `id` and a `result`, and that `result` can take two shapes. One is `GetPromptResult`, which always has a `messages` array. The other is `InputRequiredResult`, which the server sends when it needs additional input before it can complete the request. An example of the second shape:

```json
{
  "resultType": "input_required",
  "requestState": "eyJwcm9ncmVzcyI6IjUwJSIsInN0YXRlIjoicHJvY2Vzc2luZyJ9"
}
```

Check `resultType` before reading `messages`, because that field tells the client how to parse the object. An `InputRequiredResult` MUST contain `inputRequests`, `requestState` or both. `inputRequests` is a map of server-initiated requests that the client must fulfill.

## There seems to be nowhere to put the client's answers

The parameters of `prompts/get` have room for them. `GetPromptRequestParams` inherits three fields from `InputResponseRequestParams`: `_meta`, `inputResponses` and `requestState`. The client's responses to server-initiated input requests go in `inputResponses`, keyed by the same identifiers that the server used in `inputRequests`. `requestState` is an optional string.

## The result has no `resultType` at all

Servers implementing 2026-07-28 MUST include `resultType`, but servers on an earlier protocol version do not send it. When a result from such an earlier server lacks the field, the client MUST treat it as `"complete"`. In TypeScript, with `response` holding the parsed JSON-RPC response from such a server:

```typescript
const resultType = response.result.resultType ?? "complete";
```

If the field is absent from a server that implements 2026-07-28, the server is breaking a MUST requirement.